# DestVI and resolVI compared

Visium and similar spatial transcriptomics technologies record gene expression at defined locations, yet many platforms resolve only multi-cellular spots. The scvi-tools skill in Anthropic's bio-research plugin gives two workflows for such data. DestVI is a variational inference method for deconvolution: it uses a single-cell reference to estimate cell type proportions per spot. resolVI builds a spatial gene expression model.

**Shared start.** Both workflows read Visium output with `sc.read_visium("spaceranger_output/")`, run `sc.pp.calculate_qc_metrics(adata, inplace=True)`, retain spots with `n_genes_by_counts` > 200 and save counts with `adata.layers["counts"] = adata.X.copy()`.

**Choice of genes.** Here they diverge. Because DestVI requires the reference and the spatial data to overlap in genes, its workflow subsets both objects to `adata_sc.var_names.intersection(adata_spatial.var_names)`. The resolVI workflow instead keeps highly variable genes, chosen by `sc.pp.highly_variable_genes(adata, n_top_genes=4000, flavor="seurat_v3", layer="counts")`.

**Setup and training.**

| | DestVI | resolVI |
|---|---|---|
| Class | `scvi.model.DestVI` | `scvi.external.RESOLVI` |
| `setup_anndata` keywords | `layer="counts"` | `labels_key="predicted_celltype"`, `layer="counts"` |
| Construction | `scvi.model.DestVI.from_rna_model(adata_spatial, sc_model)` | `scvi.external.RESOLVI(adata, semisupervised=True)` |
| Training | `max_epochs=500` | `max_epochs=50` |

In the DestVI column, `sc_model` is a CondSCVI (conditional scVI) model already trained on the single-cell reference, so cell type information reaches DestVI through that model. In the resolVI column, the initial cell type labels sit on the spatial object itself, in `predicted_celltype`, and `semisupervised=True` tells the model to use them.